**Questions and answers: when a product's look is the risk in fto-triage**

*A competitor's patent number starts with `D`. Will the fto-triage skill chart its claims?*

No. The `fto-triage` skill, a first-look freedom-to-operate tool in the ip-legal plugin of Anthropic's claude-for-legal repository, analyzes utility patents. It tells Claude to flag and route out any patent prefixed `D` (design), `RE` (reissue) or `PP` (plant) and not to claim-chart it, meaning not to compare its claims with the product element by element. Plant patents, for instance, fall outside scope and are sent to plant-patent counsel.

*Why are design patents excluded?*

The skill explains that a wholly different test applies. Under the ordinary observer test of *Egyptian Goddess, Inc. v. Swisa, Inc.*, 543 F.3d 665 (Fed. Cir. 2008) (en banc), the question is overall ornamental appearance, and no claim chart is involved.

*Where does a design-patent overlap go?*

It must be flagged as a separate workstream. The skill routes it to two places: the design patent branch of `infringement-triage`, and design patent counsel.

*Is a design patent the only appearance-related concern?*

Trade dress is the other. If the product's appearance is the risk, the skill notes that the same facts may amount to a §43(a) product-configuration claim, and it has Claude flag that possibility as a parallel track.

*What would such a trade dress claim require?*

The skill lists two elements, each with a citation. Non-functionality comes from *TrafFix Devices, Inc. v. Marketing Displays, Inc.*, 532 U.S. 23 (2001). Secondary meaning comes from *Wal-Mart Stores, Inc. v. Samara Bros., Inc.*, 529 U.S. 205 (2000).